# Briefing: SharedArrayBuffer, HD Features and Virtual Backgrounds in the Zoom Meeting SDK for Web

**Subject.** SharedArrayBuffer appears in two sets of recommendations in the browser-support reference of the Zoom plugin for Claude (`partner-built/zoom-plugin` in anthropics/knowledge-work-plugins). It becomes usable only when COOP/COEP headers are enabled.

**HD features.** Enabling SharedArrayBuffer headers for HD features is one of four steps that the reference recommends for maximum compatibility. The other three are to use Chrome or Edge on desktop, to test on iOS Safari for mobile users, and to provide fallback messaging for unsupported features.

**Detection.** An app finds out whether HD features are available by testing the type of the global:

```javascript
// Check SharedArrayBuffer for HD features
const hasHD = typeof SharedArrayBuffer === 'function';
```

**Virtual backgrounds.** The advice here has a browser part and a SharedArrayBuffer part. The app should require Chrome, Edge or Firefox, on desktop only, and should ensure that SharedArrayBuffer is enabled. Safari users won't have this feature.

**How the lists differ.** The browser lists for the two goals are not identical. General compatibility advice names two desktop browsers, Chrome and Edge. Virtual background advice names three, adding Firefox. Safari enters each list in a different role: iOS Safari is the browser to test on for mobile users, and Safari is the browser whose users go without virtual backgrounds. A Safari participant looking for a virtual background is one case of an unsupported feature, the kind of case for which the reference recommends fallback messaging.